`betas`, `anthropic-beta` and `--beta` are three spellings of the same requirement: listing a Claude Managed Agents (beta) session's files by `scope_id` needs `managed-agents-2026-04-01`. Each belongs to one interface.

- Anthropic SDK: pass `betas: ["managed-agents-2026-04-01"]` on `client.beta.files.list({scope_id: session.id})`.
- Raw HTTP: send the header `anthropic-beta: managed-agents-2026-04-01`.
- `ant` CLI: add `--beta managed-agents-2026-04-01` to `ant beta:files list --scope-id`.

The value is identical in all three, and only the place where it is written changes.